**Q: I keep seeing an Oxford Economics plugin in the Claude marketplace. What does it actually add to Claude?**

The plugin is the Oxford Economics MCP connector, which links Claude to material produced by Oxford Economics. Once it is in place, Claude can draw on Oxford Economics' research, its reports, and its economic data and forecasts. The listing describes the purpose as helping users answer questions about economies, markets, sectors, and regions. A user could ask about the outlook for a particular national economy or about conditions in one industry sector, and Claude would have Oxford Economics material to work from. The listing summarises the offer in one line: "Access Oxford Economics’ trusted economic analysis and data directly in Claude."